Leila is prototyping a code assistant on her laptop and would rather not keep a keyword search server running just to try a second scoring pass on her results. The reranking example in the Claude Cookbook guide "Enhancing RAG with contextual retrieval" (September 13, 2024) fits her setup.

Earlier in the guide, Contextual BM25 hybrid search merges semantic results with BM25 keyword results from Elasticsearch. The reranking example does not build on that full hybrid system. To keep the pipeline simpler, it starts from contextual embeddings alone, meaning chunks that were embedded after relevant context was added to them. The Python function `evaluate_db_rerank` draws its candidates directly from the vector database:

```python
semantic_results = db.search(query, k=k * 10)
```

Cohere's `rerank-english-v3.0` model then scores those candidates. When Leila reads the guide's reranking numbers, they describe contextual embeddings plus reranking, with no BM25 component.